The token log of a Ruby pet-adoption site fills up correctly, yet the box that should show Claude's animal biography stays empty. The code in question:

```ruby
message = stream.accumulated_message
puts message.usage.output_tokens
stream.text.each { |text| print(text) }  # yields nothing
```

Here `stream` comes from `client.messages.stream` in the Anthropic Ruby SDK, and the order of the helper calls is the problem. `stream.accumulated_message` waits for the end of the stream, so by the third line the stream has been consumed and `stream.text` has no text to give.

Reading the text first and asking for the final message second fixes the page:

```ruby
stream.text.each { |text| print(text) }
message = stream.accumulated_message
puts message.usage.output_tokens
```

The biography now prints as the Claude API streams it, and the usage figure follows at the end.